Event organizers use a Claude app that turns a schedule into several outputs: a venue map, an interactive agenda page, a printable programme and a data export. The developer wants to know what reviewers will see for each file without leaving the eval report.

In the claude-api skill's full eval viewer (`build-report.mjs`), the attachment's `kind` decides the display. The venue map, as `image` or `svg`, appears inline. The agenda, as `html`, loads in a sandboxed scrollable iframe. The programme, as `pdf`, opens in the browser's native viewer. The export, as `json` or `text`, shows in a `<pre>` block. Each attachment has a Hide/Show toggle, so a reviewer can collapse the ones that are not under review. This rendering needs the full viewer, which is usually absent; the lite report links the trace file and displays none of these types.